"Core MCP features" is the first part of the Claude Academy course "Model Context Protocol: Advanced Topics", where MCP stands for Model Context Protocol. It teaches three topics, and each one gets a lesson followed by a walkthrough. The six entries appear in this order: "Sampling", "Sampling walkthrough", "Log and progress notifications", "Notifications walkthrough", "Roots", and "Roots walkthrough".